A job working through a queue of resources with the Compliance API may reach one that has been deleted, or one that never existed. The typical sign is a 404 Not Found whose message names that resource. In most cases the job should drop the item from the queue instead of asking again. Not every 404 has this meaning, though, since certain ones are exceptions with a different cause.